**Can a menu item say just "Claude"?**

*A colleague told me the word "Claude" can never stand alone in a partner UI and must always read "Claude Agent". Our sidebar has a menu titled "Agents", and "Agents > Claude Agent" looks repetitive. We're on Claude Managed Agents.*

Your colleague's rule is too strict. The branding guidelines for partners integrating Claude Managed Agents (beta) allow the bare name "Claude" when it appears within a menu already labeled "Agents". Your sidebar meets that condition, so the entry can read "Claude" under the "Agents" heading. The permission depends on that label being there. If you reuse the entry in a dropdown with no "Agents" label, switch to "Claude Agent", which is the preferred form for dropdown menus.